**Q: I'm new to this. When cubic says Claude's confidence is "well calibrated," does that mean an 80% confidence score is right roughly 80% of the time?**

That is the meaning. cubic, an AI-powered code review platform, chose Claude Sonnet 4 partly for this trait, and Anthropic's case study on cubic described it with the same example: when Claude reports being 80% confident about something, it is typically correct about 80% of the time. Calibration is the match between stated confidence and actual accuracy. The case study said this match makes Claude's confidence levels reliable indicators for teams. Note the word "typically": the description is of a general tendency across many judgments.